**One set of projects for quick questions and long tasks**

A transportation planner keeps her corridor study instructions and folder references together for long drafting tasks. For quick questions, she has started building a second copy of the same setup, and she wonders why her teammate cannot find either one.

She uses Claude Desktop on Claude for Government, where the second copy is unnecessary. Chat, the mode for simple conversations, and Cowork, the mode for longer tasks with a local workspace folder, share one list of projects. The project she made for Cowork is the same project she sees in Chat.

Her teammate cannot find it because projects are not shared between users. Each project is stored in the application data directory on its user's own device, and there is no service-side project store. The teammate creates his own project on his device.